**`created_at` and `updated_at` on `RBACGroup`**

`created_at` and `updated_at` are the two timestamp fields of the Claude API's `RBACGroup` object. `created_at` records when the RBAC Group was created, and `updated_at` records when it was last updated. Both are strings in RFC 3339 date-time format. The object comes from the RBAC Groups API, available to Claude Enterprise organizations only.

```json
{
  "created_at": "2024-10-30T23:58:27.427722Z",
  "updated_at": "2024-10-30T23:58:27.427722Z"
}
```